**Getting the fast model to think harder**

Lucia runs a homework helper on Claude Haiku 4.5 because students want quick answers. Multi-step word problems are harder than the rest of the traffic, and she has been waiting for the model to notice this and slow down by itself. A colleague told her that the fast model simply can't reason.

The colleague is mistaken. Claude Haiku 4.5 supports reasoning, and it can think through harder problems when extended thinking is enabled with a token budget, an allowance of tokens for that thinking. The catch is that Haiku won't decide on its own how much reasoning a request needs. That is the difference from Claude Opus and Claude Sonnet.

The decision therefore belongs to Lucia's application. For the word problems, she enables extended thinking on Claude Haiku 4.5 and sets a token budget.